**Tracking a member's Cowork use**

Completed tool actions, connector invocations and finished Dispatch (background agent) turns show how much a member works in Cowork. A Claude Enterprise organization reads them as `action_count`, `connectors_used_count` and `dispatch_turn_count`. The number of different connectors used in Cowork sessions is a separate figure, `distinct_connectors_used_count`. Over a range requested with `starting_date` it is an estimate with typical error below 2%, and it is null on an aggregated row whose distinct count cannot be computed. All of these belong to `cowork_metrics`, returned by `GET /v1/organizations/analytics/users` to API keys scoped `read:analytics`.